**Q: I assumed Claude Code on my laptop talks directly to Claude Code on my desktop when one session messages the other. Is it peer-to-peer?**

No. In Claude Code cross-session messaging, where Claude sends text from one of your sessions to another, a message for a session on another of your machines goes through Anthropic servers and arrives over that machine's Remote Control connection. A message for a cloud session also goes through Anthropic servers, and from there straight to the cloud session. Only messages between sessions on the same machine skip Anthropic servers.

Check your version too: starting a conversation with a session on another of your machines requires Claude Code v2.1.225 or later.